"Pay as you go" is the model that SEP-2575 (created 2025-06-18) adopts for complexity and state in the Model Context Protocol (MCP). The phrase refers to protocol overhead. Under this model, MCP provides simple, stateless features by default. The overhead of stateful, long-lived connections is introduced only in the cases where that functionality is actually required, so an exchange that has no need for it does not carry it.